Fatima is building a "sent by" column for a page that lists flagged Claude API messages. Her first version assumes a person's email is always present, and it crashes on messages sent by automated jobs.

The data comes from Get Review Item, the beta Compliance API endpoint `GET /v1/compliance/review/items/{item_id}`. Its `actor` field says who a message is attributed to, and the shape depends on `type`:

- `user_actor` has `user_id` and `email_address`.
- `api_actor` has `api_key_id` (`apikey_...`) and is used when the message is attributed to no user or service account.
- `service_account_actor` has `service_account_id` (`svac_...`).
- `federated_actor` is a cloud identity, with `provider` and `subject`.

The whole field is null when no sender was recorded. Fatima's fix is to check for null, branch on `actor.type`, and accept a type she doesn't know, since new ones can appear.